**Covering all subdomains of googleapis.com in Claude Tag**

To let one Google Cloud connection in Claude Tag match requests to every subdomain of `googleapis.com`, an admin needs only a single allowed-hosts entry rather than a list of individual subdomains. That entry leaves out one host, `googleapis.com` itself, so a request to the bare domain isn't matched by it. In the allowed hosts of a connection made through **Federated agent access**, the entry with this reach is the wildcard:

```
*.googleapis.com
```